**System messages have their own content and block types in Java v3 (Claude API)**

System messages stopped sharing a content class with the other roles when the Claude API Java SDK reached v3 (API version `2026-10-21`). Their class is `SystemMessageParam.Content`, which is the type `addSystemMessage` accepts. Its blocks are `TextBlockParam`, so the `ContentBlockParam.ofText` wrapper from v2 drops out:

```java
// v2
builder.addSystemMessageOfBlockParams(List.of(ContentBlockParam.ofText(textBlock)));

// v3
builder.addSystemMessageOfBlocks(List.of(textBlock));
```

Beta system content is made of `BetaSystemMessageParam.Content.SystemMessageContentBlock` values, which offer `ofText`, `ofToolAddition`, and `ofToolRemoval`. Beta callers of v2's `addSystemMessageOfBetaContentBlockParams` end up at the same new name, `addSystemMessageOfBlocks`.